`doceditor-plugins` is a skill in ONLYOFFICE Developer Tools, a plugin in the Claude marketplace. It provides guidance for plugins that run inside the ONLYOFFICE Docs editors, at v10.0.0. Such plugins are HTML/JS add-ons that have a `config.json`, an `index.html` and `window.Asc.plugin`, and they add elements such as a toolbar button or a side panel.